**"disabled" worked last month on Opus 5, now fails on Opus 5.5**

*Only the model changed. The body still has `"thinking": {"type": "disabled"}` with effort `medium`, and now I get a 400. Would a different effort fix it?*

No effort value will. Claude Opus 5.5, like Claude Opus 5.6 and Claude Sonnet 5.6, always thinks, and the Messages API returns a 400 for `{"type": "disabled"}` at every effort level on those three. Your old call succeeded because Claude Opus 5 accepts `disabled` at effort `high` or lower. Even Opus 5 returns a 400 when it is paired with `xhigh` or `max`.

On Opus 5.5, remove `thinking` or send `{"type": "adaptive"}`, and control depth through `output_config.effort`.